**Q: I assumed that adding a marketplace in Claude Desktop on 3P pushes its plugins to everyone. Nothing got installed. What am I missing?**

Listing a marketplace in `allowedPluginMarketplaces` only offers it by default. The entry's `installationPreference` field decides whether users install plugins or receive them automatically:

- `available` (default): users add plugins themselves.
- `auto_install` ("Added by default"): installs the plugins, including ones that arrive later. A plugin that is removed stays removed.
- `required`: reinstalls the plugins at every sync.
- `by_plugin` ("Set for each plugin"): you choose per plugin in the entry's `plugins` map.

On a public host, `auto_install` and `required` need a pinned source: a full commit SHA in `ref`, or `manifestSha256` for a `url` source. Private repositories with a credential, and four marketplaces that Anthropic curates when no `ref` is set, are exempt.